**Where hook events go in a Claude Code plugin's `hooks.json`**

Hook events in a Claude Code plugin's `hooks.json` file belong under a `hooks` key. A plugin author who declares events such as `PreToolUse` or `PermissionRequest` should nest them beneath that key. Moving the events under `hooks` is the fix when Claude Code shows the message `hooks.json declares PreToolUse/PermissionRequest` for the plugin.